# Design note: where input goes when a subagent transcript is open in Claude Code

Claude Code lets you open the transcript of a subagent or of a fork, which is a subagent that inherits the conversation so far. What you type in that view could be meant for the viewed agent or for the main conversation, so Claude Code routes it by type.

| Input | Handling |
| :- | :- |
| Follow-up messages | Go to the viewed agent |
| Skills | Go to the viewed agent |
| `/btw` | Answers from the open transcript on v2.1.314 or later |
| `/compact`, `/clear`, `/rewind` | Act on the main conversation, after you confirm |
| `/model`, `/fast` | Don't run from this view |
| Other built-in commands | Go to the main conversation |

## The two safeguards

`/compact`, `/clear`, and `/rewind` affect the main conversation even though a different transcript is on screen. For that reason Claude Code asks for confirmation before running any of them here. `/model` and `/fast` set the model and fast mode of the main conversation, which is why they don't run from this view.

## Message timing

The viewed agent may be waiting on other work when you write to it. On Claude Code v2.1.286 or later, sending with `Ctrl+Enter` or `Ctrl+X Ctrl+S` has it read the message before that work finishes. Any shell command or subagent it was waiting on moves to the background and keeps running, provided it can move there. The early read doesn't happen while the agent is writing a response or waiting on work that can't move to the background. In those cases the agent carries on and reads your message once that finishes.